Every night, Mei's pipeline checks out her team's own repository and runs `claude ultrareview`. The job has `CI=true` and no terminal, and it dies with `Error: Workspace not trusted`.

In Claude Code v2.1.309 or later, setting `CLAUDE_CODE_DISABLE_ULTRAREVIEW_TRUST_CHECK` to `1` keeps `claude ultrareview` from exiting with that error when it runs without a terminal or with `CI=true`. The command still asks about trust when it can. From v2.1.314, the same variable also skips the trust check in `/ultrareview` and `/code-review ultra`.

She sets it in the job's launch environment, not in a settings `env` block:

```bash
export CLAUDE_CODE_DISABLE_ULTRAREVIEW_TRUST_CHECK=1
claude ultrareview
```

The variable belongs only where every review starts in a folder she trusts. Mei uses it on the job for her own repository and leaves it off the job that checks out code from outside contributors.